Vision is a capability of every Claude model: each one can take images as input. Its support status is "Always on" for the Messages API and "Always on" for Claude Managed Agents. That status does not lift platform rules. On Amazon Bedrock, Amazon Bedrock (bedrock-runtime), and Claude Models on Google Cloud (Google managed), for example, an image has to arrive as a base64 source, which is encoded data embedded in the request body, and URL or Files API `file_id` references are unavailable.